When the engineers at a publishing house began getting approval prompts, the editorial coordinator worried that her weekly automated manuscript roundup would break too. The company uses Claude Desktop through an LLM gateway that forwards requests to the Claude API. For such gateways, Anthropic can end Claude Code's built-in safety check early for the organization's Code sessions. That check is the temporary fallback that reviews Claude's actions in Auto mode in place of the model provider.

Her roundup is a scheduled task in the Claude tab, so an early end leaves it alone. Ending the check early doesn't affect tasks or scheduled tasks in the Claude tab. It also doesn't affect sessions in which the provider answers that it doesn't run the review or has turned the review off. The check still ends for all organizations on February 16, 2027, in Code sessions, tasks, and scheduled tasks.